# Traces and Spans on Claude Platform

OpenTelemetry, often shortened to OTel, is a vendor-neutral standard that most observability platforms support. Two of its terms matter most. A *trace* is the full record of one request as it passes through your system. A *span* is a single step inside that trace, such as a model request or a tool use.

Both the Claude API and the Anthropic SDK can produce OpenTelemetry traces. They cover Messages API requests, tool uses, and Managed Agents sessions. You don't need a dedicated viewer, because the traces go to the observability platform that you already run.

The spans carry attributes from the GenAI semantic conventions. A platform that supports those conventions can therefore recognize spans from the Claude API and the Anthropic SDK with no extra setup on your side.

Teams use these traces for four kinds of work:

1. **Debugging.** A failed or slow request can be examined through its trace.
2. **Monitoring.** Traces let you track token spend and latency.
3. **Evaluation.** Real traffic recorded in traces can be the basis for evals.
4. **Attribution.** Each request can appear inside your application's own traces, linked to the user or feature that sent it.

As an illustration, suppose a support chat feature sends a Messages API request and then a tool is used. The model request is one span and the tool use is another. Viewed inside the application's trace, those steps are tied to the support chat feature that started them.